**Q: So we're nearing day 90 of Anthropic's life sciences pilot roadmap. What gets set up for round two, and how do we decide what to do next?**

In Days 61–90, Anthropic's Enterprise AI Transformation Guide for Life Sciences has the organization stand up a center of excellence, seeded with the pilot's champions and the validation practices already proven, so the second wave starts faster than the first. Choosing the next use cases happens in the same month. The guide says to let cross-functional demand from your showcases guide the queue, and to sunset, meaning retire, anything that didn't earn its place.